**Questions and answers: images in Claude API requests (TypeScript SDK)**

*Which call accepts an image?* Vision, meaning Claude answering questions about a picture, goes through `client.messages.create` in `@anthropic-ai/sdk`. The user message's `content` becomes an array that holds an image block, `{ type: "image", source: {...} }`, and a text block, `{ type: "text", text: "..." }`, which carries the question.

*How can the picture be supplied?* The `source` object takes either a URL or base64-encoded data.

*What does the URL form look like?* It has two fields, `type: "url"` and `url`. The text block follows the image block:

```typescript
import Anthropic from "@anthropic-ai/sdk";

const client = new Anthropic();

const response = await client.messages.create({
  model: "claude-opus-5-6",
  max_tokens: 16000,
  messages: [
    {
      role: "user",
      content: [
        {
          type: "image",
          source: { type: "url", url: "https://example.com/image.png" },
        },
        { type: "text", text: "Describe this image" },
      ],
    },
  ],
});
```

*And when the picture is a file on disk?* Read it with Node's `fs` module, convert the bytes to a base64 string, and put that string in `data`. The object below takes the place of the image block above:

```typescript
import fs from "fs";

const imageData = fs.readFileSync("image.png").toString("base64");

const imageBlock = {
  type: "image",
  source: { type: "base64", media_type: "image/png", data: imageData },
};
```

*Do both forms need `media_type`?* Only the base64 form has it. A base64 source consists of three fields: `type: "base64"`, `media_type` (for example `"image/png"`) and `data`. A URL source consists of `type` and `url` alone.

*Where does the answer appear?* In `response.content`, an array of content blocks. Check `block.type === "text"` before reading `block.text`.